**What to collect before running EDGAR analysts on Archil**

Three things come from the Archil console before managed-agent analysts can read SEC filings from an Archil disk. You need the disk's `dsk-...` ID, a Disk Token found on that disk's page, and an API key created on the API keys page. Your own machine needs `jq`, Python 3.10 or newer with the Archil SDK installed by `pip install -r requirements.txt`, and the `ant` CLI at 2.0 or later, available through `brew install anthropics/tap/ant` and authenticated with `ant auth login`. This is the prerequisite list of the Archil EDGAR demo in the anthropics/claude-quickstarts repository.